A logistics company's engineering team has connected several MCP servers, which supply tools to a coding agent. One of them indexes the company's internal wiki and exposes a tool named `search_docs`. When a developer asks the agent about Claude API pricing, it calls that tool and returns a page about freight rates.

The tool name alone does not identify the Claude Platform docs MCP server, the recommended route to current Claude Platform documentation. A tool belongs to that server only if the name of the server offering it contains `claude-platform`. A `search_docs` tool from any other server is a different tool, even though the names match. The developer should check the server name behind the tool. If no connected server has `claude-platform` in its name, the agent should read the platform.claude.com docs with a web fetch tool or `curl` instead.